**Getting video into your own meeting window**

To have render slots for video inside an app-owned window, a Windows app in the Zoom Meeting SDK's Custom UI mode builds its objects in a fixed sequence while the meeting connects. Slots come from `pContainer->CreateVideoElement(&pElement, type)`, the final step. Before that, the container is configured with `Show()` / `SetBkColor()` and, one step earlier, registered for layout and render events through `pContainer->SetEvent(&containerListener)`. The container is the rendering surface made by `pMgr->CreateVideoContainer(&pContainer, hParentWnd, rc)`, called after `pMgr->SetEvent(&listener)` registers destroy notifications. The chain begins, per the partner-built Zoom plugin in anthropics/knowledge-work-plugins, with the global `CreateCustomizedUIMgr(&pMgr)`.